Before building an onboarding report, an IT administrator named Leila wants a quick check that her key works, followed by a list of who is in the workspace. The notion-api skill in anthropics/claude-tag-plugins lists three Notion API user endpoints:

```
GET /users/me
GET /users
GET /users/{id}
```

`GET /users/me` returns the integration's bot user, and the skill calls it good for auth sanity checks, so Leila runs it first. `GET /users` then lists all users in the workspace and takes the params `start_cursor` and `page_size`. That list includes both people and bots, which matters if her report is meant to count only humans. When she needs a single account, `GET /users/{id}` returns one user.